**Letting a managed agent work on files that live on GitHub**

An agent asked to review or fix code needs the repository's files within reach. Claude Managed Agents (beta) provides them by mounting the repository on the session as a session resource. For Java developers this means describing the repository with `BetaManagedAgentsGitHubRepositoryResourceParams` and handing that object to `.addResource(...)` on `SessionCreateParams.builder()`:

```java
var repo = BetaManagedAgentsGitHubRepositoryResourceParams.builder()
    .url("https://github.com/org/repo")
    .mountPath("/workspace/repo")
    .authorizationToken("ghp_your_github_token")
    .build();

var sessionBuilder = SessionCreateParams.builder().addResource(repo);
```

The same builder also takes the agent and environment IDs.